Sprint planning at a small analytics company keeps stalling on one question: which of the rivals' recent launches do we actually need to respond to? The product owner has a positioning deck, but it describes lasting strengths and weaknesses, and recent releases get buried in it.

When running a competitive teardown in Claude Cowork, he can ask explicitly for what still needs a response. Including the phrase "everything they shipped last quarter that we haven't answered" turns the competitors' changelogs into a backlog conversation, kept separate from the evergreen positioning. He lists the changelog among the sources Claude should browse, then ends the prompt this way:

```
Call out where we clearly win, where we're exposed, and everything they shipped last quarter that we haven't answered.
```

The wins and exposures serve positioning, while the unanswered releases give his team a list to discuss in planning.